**Q: I figured the cookbook's SMS chatbot uses Haiku as an arbitrary default. Can I swap in Claude Sonnet 5.5 and leave the request alone?**

No, the model was picked on purpose. The Claude Cookbook "Tool choice" notebook (published May 15, 2024) sets `MODEL_NAME = "claude-haiku-5-5"` because Claude Haiku 5.5 accepts forced `tool_choice`. Its SMS chatbot makes this call with the Anthropic Python SDK:

```python
MODEL_NAME = "claude-haiku-5-5"

response = client.messages.create(
    system=system_prompt,
    model=MODEL_NAME,
    max_tokens=4096,
    tools=tools,
    tool_choice={"type": "any"},
    messages=messages,
)
```

Here `system_prompt` holds the bot's rules, `tools` its two tool definitions, and `messages` the user's message. The value `{"type": "any"}` makes a tool call mandatory, and Claude Sonnet 5.5 rejects it with a 400, as do Claude Opus 5.5 and Claude Fable 5.1. One option on those models is `{"type": "auto"}` with an explicit instruction naming the tool.